# Troubleshooting the "Apply settings from your organization?" dialog

These entries cover Claude Desktop devices that get their configuration from a bootstrap server, an HTTPS endpoint that returns per-user settings.

**No settings from the server have applied, and a dialog is open.**
The response holds a value that needs consent and is being delivered for the first time. No part of the response takes effect until the user clicks **Allow**, which applies all of it.

**The app closed when the user dismissed the dialog.**
This is expected. **Quit**, Esc, and closing the dialog each quit the app, and it asks again on the next open.

**A user who already approved sees the dialog again.**
Approval is recorded per delivered value, so check whether the server changed one. For a `managedMcpServers` or `allowedPluginMarketplaces` entry, the executable-related fields are approved together as a unit.

**It is unclear which key triggered the prompt.**
Read the desktop log. It names the keys awaiting consent and records what the user decided.

**Some devices prompt and others do not.**
Compare where `bootstrapUrl` came from. Machine-scoped device management (`HKLM` policy on Windows, a configuration profile on macOS, `/etc/claude-desktop` on Linux) is trusted without a prompt by default. A local configuration file or user-scope registry policy shows the dialog by default.

**Managed devices never prompt, although the trust setting was turned off before export.**
In versions before Claude Desktop 20.10192.0, a profile exported from the in-app configuration window omits `trustBootstrapDelivery` when the setting is off. Select **Ask each user** in the **Trust bootstrap-delivered settings** menu, which 20.10192.0 or later shows, and export the profile again.